Priya runs operations for a small logistics firm and keeps a list of chores she would like software to handle: routing requests, chasing approvals, answering routine questions. While browsing the plugins in the Claude marketplace, she comes across an entry she doesn't recognize and wants to know what kind of product sits behind it before she reads further.

The entry is Tines 3B. According to its listing in the Claude marketplace, Tines 3B is an AI-native platform for building agents, apps, and automations. Those are the three kinds of things the listing says people build on it. The marketplace entry itself is a connector, which links Claude to a user's 3B tenant. So there are two parts for Priya to keep apart: Tines 3B is the platform where the agents, apps, and automations are built, and the connector is what lets Claude work there.